**One giant instruction file or several small ones**

The office manager at an architecture studio has put everything into one long document for Claude: meeting minutes, invoice wording, client emails, and site visit reports. She worried that splitting it would force her to pick one part per conversation.

For custom skills, which are folders with a `SKILL.md` file of instructions that Claude loads when a task matches the skill's description, the recommended practice is to keep each one focused. She should create separate skills for different workflows, for instance one for minutes, one for invoices, one for emails, and one for reports.

Several focused skills combine better than one large skill, and Claude can use more than one skill in a conversation. Splitting the document therefore leaves her free to work on minutes and a client email in the same chat.